**Will Claude Desktop get through the office proxy?**

Priya manages laptops for a shipping company where all web traffic leaves through a corporate HTTP proxy. Before rolling out Claude Desktop on 3P (the third-party deployment of the desktop app), she blocks out a week for network work.

She may not need it. In most environments, Claude Desktop on 3P works behind a corporate HTTP proxy without extra configuration. Three cases call for setup:

1. Claude should use a different proxy from the one in the operating system settings. She then pins a proxy from managed configuration, which requires Claude Desktop 1.44121.1 or later.
2. The proxy inspects TLS traffic. The devices must then trust the proxy's certificate.
3. The proxy asks for a username and password. Each device then runs a local forwarding proxy that authenticates to the corporate one.

Priya's proxy does inspect TLS, so certificate trust is her only task.